**Q: A teammate says every current `mcp-client-*` beta header is interchangeable across Claude's platforms. True?**

Not for all of them. Three header values are current for the MCP connector, the beta Messages API feature that connects Claude to remote Model Context Protocol (MCP) servers, and one has narrower reach. `mcp-client-2026-09-15` is listed for just two platforms: the Claude API and Claude Models on Google Cloud (Anthropic managed). Claude Platform on AWS and Microsoft Foundry do not list it. When a request goes to either of those, use `mcp-client-2026-11-21` or `mcp-client-2025-11-20`. Your teammate is right about those two values, which all four platforms accept.